Sentry, the software monitoring platform, reached two volume figures with Claude, according to Anthropic's case study on the company. It gained the ability to efficiently process over 1 million RCAs a year, where RCA stands for root cause analysis. It also provided near-immediate reviews on over 600k pull requests a month. The case study is about Sentry's AI debugging agent, Seer, and its use of Claude Managed Agents.